**Q: I patched tau2-bench so the agent picks up thinking and effort settings. Before I start a whole sweep, how can I check the patch does anything?**

Run 2-3 tasks with the knobs on, then with them off, and compare. That is the pre-sweep sanity check in the eval-audit-and-sweep skill from Anthropic's "Picking the Right Model" workshop. The knobs are the thinking and effort settings, which the skill's patch to `src/tau2/agent/llm_agent.py` reads from the environment variables `TAU2_AGENT_THINKING` and `TAU2_AGENT_EFFORT`. The check confirms that the patch is actually plumbed through to the agent's completion call. According to the skill, the quickest signal is the cost shown in the terminal's `Agent Performance Metrics` panel.